A university's technology coordinator wants to know how Claude is configured in the engineering faculty's Slack workspace, both what was set there and what takes effect in the end. Get Slack Workspace, a Claude Tag endpoint in Anthropic's beta API, gives either view. Called plainly, its `settings` field holds only what the workspace stores itself; a null setting is not set on the workspace and is inherited. For the effective view, the coordinator adds a flag:

```
GET /v1/organizations/claude_tag/slack_workspaces/{id}?include_inherited=true
```

`settings` then holds what applies once the organization's Slack defaults are taken into account. If a settings level could not be read, the request fails with 503 rather than resolve against it.